Positions, valuations, cash flow and platform-computed performance metrics for a client's alternative investments are what an advisor's brief can draw from iCapital, which calculates those metrics itself. Funds that a household holds through CAIS are recorded in a separate alternatives book, the one that CAIS keeps. Both characterizations come from Step 1 of the alts-brief skill in Claude for Financial Advisors, Anthropic's plugin of advisor workflows for Claude Cowork, where the two platforms are listed alongside Addepar as places to read a household's alternatives.